**Fetching the remaining buckets of a cost report**

When a date range contains more time buckets than one response returns, the Claude API's legacy Get Cost Over Time report (Claude Enterprise plan, `read:analytics` scope) is read across several requests. A response's `next_page` field supplies an opaque cursor string. To continue, the client sends that string back in a follow-up request as the `page` query parameter.

```
GET /v1/organizations/analytics/cost_report?starting_at=2026-03-01T00:00:00Z&bucket_width=1h&page=<cursor from next_page>
```